Before a privilege log is served, the reviewing attorney needs to know which authorities to re-confirm, and source tags on the citations give that signal. For this reason the tags must stay intact: Claude is instructed not to remove them or merge them. Citations whose tag includes `verify`, such as those from a web search or from model knowledge, belong at the front of the checking queue because their fabrication risk is higher. Both points come from the privilege-log-review skill in the litigation-legal plugin of Anthropic's claude-for-legal repository.